**Q: One of the MCP servers we deploy through Claude Desktop on 3P can delete documents. Can I let Claude search with it but keep it away from deleting?**

You can, with per-tool rules. Each managed MCP server entry accepts a `toolPolicy`, where an administrator sets individual tools to `allow`, `ask`, or `blocked`. For your case:

```json
{
  "name": "internal-search",
  "transport": "http",
  "url": "https://mcp.example.corp",
  "oauth": true,
  "toolPolicy": { "search": "allow", "delete_document": "blocked" }
}
```

Here the `search` tool is allowed and `delete_document` is blocked. Setting tool permissions is an optional step when you add a server, so an entry doesn't have to include `toolPolicy` at all.